**Haiku for an agent that thinks between tool calls: possible?**

*I assumed that this was an Opus-only thing. Which Opus, Sonnet and Haiku IDs are supported?*

It isn't limited to Opus. Anthropic's Claude API tutorial on thinking across tool calls runs its sample code on `claude-opus-5-6`, but its supported-model list includes two Haiku models and four Sonnet models next to seven Opus models.

- Haiku: `claude-haiku-5-5`, `claude-haiku-4-5-20251001`
- Sonnet: `claude-sonnet-5-6`, `claude-sonnet-5-5`, `claude-sonnet-5`, `claude-sonnet-4-6`
- Opus: `claude-opus-5-6`, `claude-opus-5-5`, `claude-opus-5`, `claude-opus-4-8`, `claude-opus-4-7`, `claude-opus-4-6`, `claude-opus-4-5-20251101`

Copy the IDs exactly. Two of them, `claude-haiku-4-5-20251001` and `claude-opus-4-5-20251101`, end in a date suffix, while the other eleven have none. The list also names several Fable and Mythos models.